Asana appears on the Claude Marketplace under the label "agentic work management platform," marked as powered by Claude. Its listing there describes the product as "the operating system for human-agent teams," meaning teams made up of both people and AI agents. According to that listing, enterprises use Asana to run critical work across people, AI agents, and business systems, covering the work from plan to outcome.